**Q: I assumed my plugin's config is where I choose what permissions the OAuth login asks for. Is that how it works in Claude Code?**

It isn't. OAuth scopes, the permissions granted during login, are determined by the MCP (Model Context Protocol) server, and users see the required scopes during the consent flow. As a plugin author, your part is documentation: the authentication reference in the plugin-dev toolkit's mcp-integration skill advises listing the required scopes in the plugin's README. Its example looks like this:

```markdown
## Authentication

This plugin requires the following Asana permissions:
- Read tasks and projects
- Create and update tasks
- Access workspace data
```